A clean plan followed by a failed apply, possibly with dependent resources already destroyed, can happen when Terraform forces the replacement of a resource that the Anthropic Terraform provider protects. The provider isn't told about replacements forced by a tainted resource, by `replace_triggered_by`, or by `-replace`, so the plan can pass. The setting that then stops the apply is `deletion_protection`. To avoid this outcome, switch that argument off first and force the replacement afterward.